Deleting a contact, messaging in bulk, searching property listings and handling BoldTrail account settings are four requests that Claude cannot fulfill through its connection to BoldTrail. Real estate agents, team leads and brokers will find all four stated as unavailable among the limitations of the BoldTrail plugin in the Claude marketplace.